# Questions about Claude Tag watching other Slack channels

Claude Tag is Claude working in Slack. These answers cover what flows back to you from channels other than the one you asked in.

**Can Claude keep an eye on a channel for me?**
Yes. A follow is a request to watch another public channel, or one thread in it, and Claude has to be a member of that channel. For example:

```
@Claude follow #incidents and tell me here if anything mentions billing
```

**Will Claude start talking in `#incidents`?**
No. It reads new messages there and acts in the conversation where you made the request.

**When does a follow end?**
Tell Claude to stop once it no longer matters. A follow created from a thread also lapses after that thread has gone 7 days with no new message.

**Do guests change anything?**
They do. While the conversation you asked from includes guests or is shared with another organization, followed messages aren't delivered to Claude. Plain reading has a similar limit: Claude can read another public channel it belongs to from a public channel, private channel, group DM, or one-to-one DM, but not from a channel or group DM with guests in it.

**If Claude posts somewhere for me, does it see the replies?**
It does when you asked from a channel. Claude follows the thread it posted into and answers in your conversation, not in that thread. Guests or sharing with another organization in your conversation block these replies as well. After a request from a one-to-one DM, replies under the post don't come back to you there, and you continue by writing in the DM.